**Can customer A's token be used to charge customer B?**

*Thinking through worst cases. Suppose sandbox code holding A's Linked billing access token names B's user profile in a request. Who pays?*

The request is refused. Claude Platform returns `400 invalid_request_error` when a request carries one customer's access token and names another of your user profiles. Each linked customer's OAuth access token can bill only that customer, which is the reason to use it in code that you don't fully control. You can send such a request on purpose to confirm that the limit holds. A leaked token still needs action: anyone holding A's token can bill A until it expires. Linked billing is part of Claude Platform OAuth, a Beta Service.